An account that was once linked in the Verification Portal can later be unlinked from the organization, and the Compliance API activity feed (`GET /v1/compliance/activities`) keeps a record of that change. The record identifies the detached account through `account_id`, which may be a user profile ID like "uprof_01HX...", a Google Cloud project number, or an AWS account ID. Its `type` value is `verification_portal_account_unlinked`, the counterpart of `verification_portal_account_linked`.